**What is the 8am MyCase plugin for Claude?**

8am MyCase is a plugin listed in the Claude marketplace. It links Claude to MyCase, the legal practice management software made by 8am. Once it is connected, a firm's practice data becomes reachable from inside Claude, so a user can look up and update matters, contacts, tasks, time and billing without switching out of their AI workspace. Looking things up is done by asking in plain language, while adding and updating records is a feature of the Advanced MyCase plan. The marketplace listing offers an "Add to Claude" button for installing it.